Claude Opus 5, though a legacy model, is priced above three of the four models in the current lineup. Base prices per million input / output tokens:

- Claude Fable 5.2: $8 / $40
- **Claude Opus 5: $5 / $25**
- Claude Opus 5.6: $4 / $20
- Claude Sonnet 5.6: $2 / $10
- Claude Haiku 5.5: from $0.10 / $0.50

Claude Fable 5.2 is the single current model whose base price exceeds it.